Samir's company puts its own wrapper script in front of `git` on the machines that host Claude Code's self-hosted runner. Before upgrading, he wants to know what the wrapper must permit, and how he can tell when the system that starts runners is saturated.

Claude Code 2.1.348 made a breaking change to what git reads without workspace trust need from a user's own `git` wrapper. The wrapper must allow `--exec-path`, `rev-parse` and `config`. It must also pass on `PATH` and the `GIT_*` variables. Samir checks his script against both lists.

For his second question, the release added orchestrator metrics to the self-hosted runner. They show when every `spawn-runner` hook slot is busy, and they show failures that could not be reported to Anthropic.